An evening report holds the results of the to-do list that Chelsea Larsson delegates before she leaves to be with her kids; Larsson leads Anthropic's model and product behavior design team. Walks are when Boris Cherny, lead of the Claude Code team, talks through his mental to-do list. Anthropic offered both as examples of staff accomplishing more while leaving room for thinking and being present, and the proactive agent they each use is Claude Duet.